**Q: I'm loading Claude Code Usage Report rows into a database. Which fields tell me the day, the owning org and where Claude Code was run? Is the day a plain date string like the one I send?**

Each record from the Claude API's beta endpoint `GET /v1/organizations/usage_report/claude_code` has three fields for this:

```json
"date": "2025-08-08T00:00:00Z",
"organization_id": "12345678-1234-5678-1234-567812345678",
"terminal_type": "iTerm.app"
```

`date` is the UTC day the metrics cover. Unlike the YYYY-MM-DD value you send in the `starting_at` query parameter, it comes back as an RFC 3339 timestamp at midnight UTC, so parse it as a date-time. `organization_id` is the ID of the organization that owns the Claude Code usage. `terminal_type` is a string naming the type of terminal or environment where Claude Code was used, such as `iTerm.app`.